Nobody at the telecom operator remembers making one of the claude.ai projects in the chargeback tool's inventory. The developer's goal was to stamp a department code on every ID, and this one always answers `404`. It turns out that claude.ai created the project itself, for one of its own features.

Department codes are a good use of project tags: labels made of a tag key such as `team` and a value such as `legal`, by which reports group Claude Enterprise usage and cost. The Admin API that sets them is in beta for eligible Claude Enterprise organizations. Projects that claude.ai creates for a feature of its own are outside the reach of its project tag endpoints, and a request for one fails with `404`. The chargeback tool should leave that project out of its tagging run and carry on with the remaining IDs.